**Path validation covers all six memory tool commands**

Path validation in a handler for Claude's memory tool, the application code that executes Claude's file requests, has to run on `view`, `create`, `str_replace`, `insert`, `delete` and `rename` alike. Any of them can carry a malicious path, as this request does:

```json
{
  "command": "delete",
  "path": "/memories/../../secrets.env"
}
```

The `..` segments lead out of `/memories` to a file the tool was never meant to touch, which is a directory traversal attack. Guarding only a subset of commands leaves the remaining ones open to it.